**Q: We run Claude Models on Google Cloud (Anthropic managed). EFS storage setup calls for an "Organization Admin." What does that map to for us?**

It maps to someone with `roles/claude.admin` on the Google Cloud project whose organization will use the bucket. For Enterprise Frontier Safeguards (EFS, in beta) customer-owned storage on Google Cloud Storage, the Organization Admin is the person in the Claude Console who gets the setup file and connects your bucket. On Claude Models on Google Cloud (Anthropic managed), `roles/claude.admin` identifies that person. The project matters: if you have several, look for the role on the one whose organization is going to use this bucket.